**Avoiding unverified citations in legal plugin output**

Citations stay unverified when no research tool is connected, so connecting one is the recommended starting point. Four tools are the ones the citation guardrails check for: Solve Intelligence, Descrybe, Trellis and CourtListener. The advice and the list both come from the README of Claude for Legal, the GitHub repository `anthropics/claude-for-legal`, which also treats every plugin output as a draft for attorney review.